**Problem set with solutions: counting bash tool tokens on Claude Platform**

The bash tool (`bash_20250124`) lets Claude request shell commands that an application runs. Its definition adds input tokens to every request that includes it.

**Problem 1.** A job sends 40 requests with the tool to `claude-opus-4-7`. How many input tokens does the definition add in total?

*Solution.* Claude 4.7 and later models add 325 tokens per request, so 40 × 325 = 13,000.

**Problem 2.** Repeat for `claude-opus-4-6`.

*Solution.* Claude 4.6 and earlier models add 244 tokens per request, so 40 × 244 = 9,760. That is 3,240 fewer than in Problem 1.

**Problem 3.** Which figure applies to Claude Mythos Preview (`claude-mythos-preview`)?

*Solution.* It is grouped with the newer models, at 325 tokens.

**Problem 4.** A colleague reports 13,000 as the job's whole fixed overhead for tools. What is missing?

*Solution.* The tool use system prompt is missing. It is defined per model, applies whenever any tool is present, and comes in addition to the 325 or 244 tokens.

**Problem 5.** Name the bash tool costs that vary with what the commands do.

*Solution.* Command output on stdout and stderr, error messages and large file contents all consume further tokens when returned to Claude in a `tool_result` block.

**Problem 6.** One command prints an enormous file. Does the Claude API cap the cost by clipping the result?

*Solution.* No. Tool results are not truncated by the API, and an oversized request is rejected. The application must shorten the output before sending it.